**Shared rate limits, separate ramp limit**

Rate limits on the Claude API cover Claude Opus 5.6 and Claude Opus 5.5 together: the newer model shares them with the older one, and that sharing extends to any custom limits. The ramp limit is the exception, because Claude Opus 5.6 has one of its own. For that reason, shift heavy traffic onto `claude-opus-5-6` gradually instead of in a single cutover.